Before briefing a video editor, Jonah, a creative lead at a running-shoe startup, wants to know what rival brands are showing on Instagram and TikTok right now. Competitor ads research is built into Adspirer Social Ads, a paid social agent in the Claude marketplace for Meta Ads and TikTok Ads, and one of its tools is named `competitor_ads_research`. According to the listing, it pulls any brand's live Meta and TikTok ads from the public ad libraries. Jonah can name a competitor, look at which creative and angles that brand is running, and then brief new concepts against them.